# What the Claude apps gateway derives for Claude Desktop

When Claude Desktop signs in through a Claude apps gateway, it receives its configuration in a bootstrap response. The gateway builds much of that response from settings that an administrator has already written for Claude Code: the matched policy's `cli` or `code` block and the top-level configuration in `gateway.yaml`. Four items are derived this way.

**Models.** The list comes from `availableModels`. Models that the policy blocks through `deniedModels` or `availableModelsMatch: exact` are dropped from it, provided the gateway server runs Claude Code v2.1.299 or later.

**Disabled tools.** Entries in `permissions.deny` that consist of a bare tool name become Claude Desktop's disabled tools. A `disabledBuiltinTools` value in the policy's `desktop` block is merged with them as a union. It can switch off further tools, but it cannot bring back a tool that `permissions.deny` disabled.

**Egress allowlist.** The default source is `sandbox.network.allowedDomains`. Here the `desktop` block overrides instead of merging: when `coworkEgressAllowedHosts` is set, the gateway serves that value in place of the derived list. A served allowlist containing `*` keeps Claude Desktop from turning on the Bash sandbox in the Code tab, unless the gateway also serves `allowedWorkspaceFolders`.

**Telemetry.** With both `telemetry.forward_to` and `listen.public_url` set, the response carries an OTLP (OpenTelemetry Protocol) endpoint that points at the gateway, along with the signed-in user's identity attributes. Exports that arrive at that endpoint are relayed to the `forward_to` destinations.

Settings that have no Claude Desktop equivalent never reach the response. `hooks` is one example, and scoped permission rules such as `Bash(npm *)` are another.